Picture a coding assistant on the Claude API whose last few turns must stay exactly as written and whose work cannot halt for a summary. The plain on-demand loop meets neither need, since it summarizes everything and makes the application wait. Summarizing only the older turns is called compaction that keeps recent turns. Running the request alongside ongoing work and swapping the summary block in on arrival is called compaction in the background. Both are options of compaction on demand (beta), and the assistant can use them together.